**`WorkloadIdentityCredentials` with a projected token file (Python)**

`WorkloadIdentityCredentials`, imported from `anthropic`, gives the Python SDK client its Workload Identity Federation settings. In an Amazon EKS pod, pair it with `IdentityTokenFile`, which points at the projected token, for example `/var/run/secrets/anthropic.com/token` exposed as `ANTHROPIC_IDENTITY_TOKEN_FILE`. The SDK reads the file and takes care of the token exchange and refresh.

```python
import os

import anthropic
from anthropic import IdentityTokenFile, WorkloadIdentityCredentials

client = anthropic.Anthropic(
    credentials=WorkloadIdentityCredentials(
        identity_token_provider=IdentityTokenFile(
            os.environ["ANTHROPIC_IDENTITY_TOKEN_FILE"]
        ),
        federation_rule_id=os.environ["ANTHROPIC_FEDERATION_RULE_ID"],
        organization_id=os.environ["ANTHROPIC_ORGANIZATION_ID"],
        service_account_id=os.environ["ANTHROPIC_SERVICE_ACCOUNT_ID"],
        workspace_id=os.environ.get("ANTHROPIC_WORKSPACE_ID"),
    ),
)
```